**Planning our footprint: how many Helm releases does self-hosted Claude Managed Agents need on Kubernetes, and is the database one of them?**

Plan for two. The release archive ships a pair of Helm charts that together run the whole stack on the cluster. The `cma-server` chart goes into the namespace `cma-server`, and the `cma-sandboxes` chart goes into the namespace `cma`.

The database isn't part of either chart. PostgreSQL stays outside both, so you provide it yourself: version 16 or later, at an address that the cluster can reach. You then point the server chart at it through the `database.url` value. Access to self-hosted Claude Managed Agents and its release archive is requested from your Anthropic account team.